**How the job-post-builder skill prepares a DocuSign envelope, step by step**

These are the browser steps that the job-post-builder skill, part of Anthropic's Small Business plugin, gives Claude for turning an offer letter into a draft DocuSign envelope. An envelope is the DocuSign item that carries the document, the recipients and the signature fields.

1. Navigate to `https://app.docusign.com`. The user should already be logged in. If a login screen appears, pause, ask them to log in, and then continue.
2. Click **Start**, then **Send an Envelope**. Some versions of the interface label this **New** or **Use a Template**.
3. Click "Upload Documents" and upload `[Role]-Offer-Letter.docx`, the file created in Phase 5 of the skill.
4. Under Recipients, add the candidate with the role "Signer". Ask for the candidate's name and email if they have not already been provided.
5. Add the sender as a CC recipient if the user wants a copy. Ask when unsure.
6. Set the subject line to this pattern:

   ```
   Offer of Employment — [Role Title] at [Company Name]
   ```
7. Write a warm two-line message that addresses the candidate by first name. It says that the company is pleased to extend the offer, asks them to review and sign when they can, and welcomes questions.
8. On the candidate acceptance line at the bottom of the letter, place a Signature field and a Date Signed field.
9. Save the envelope as a draft. Do not send it.

After the last step, Claude is told to hand the user the draft link, ask them to review the signature placement, and ask them to confirm in the conversation when they are ready to send.